**I build software, and I figured the Propper plugin for Claude only deals with signing by email, with nothing for putting e-signature inside my own product. True?**

That belief is mistaken. The Propper plugin's listing in the Claude marketplace includes a skill called embed-signing-in-your-app, which helps build e-signature into an application. It covers authenticating against the API, creating an agreement and placing fields from code, and letting a user sign inside your own UI instead of leaving for email. The last item answers your concern directly: the signer stays in your application's interface to sign. The skill sits alongside others in the plugin, such as build-gen-template for reusable templates and agreement-workflows for recipient roles and signing order.